**`multiagent` set on a referenced agent causes a 400**

`multiagent` is the block that lets an agent in Claude Managed Agents (beta) hand work to other agents. An agent that has it set can't be referenced by another agent's `subagents.predefined_agents` or `workflows.predefined_agents` list. A create request that tries fails with a 400 validation error, and so does an update request. The reason is that delegation reaches only one level: a lead agent delegates to the agents it lists, and nested delegation through those listed agents isn't supported.